`claude agents` is a command you run from your shell, not a slash command typed inside a session. It gives you a single screen for your background Claude Code sessions, which is useful when several pieces of work are running in parallel. The command is still a research preview.

```bash
claude agents
```